`time-config.md`, the time-configuration reference of the Claude for Manufacturing `onboarding` skill, gives two reasons for keeping a measured timestamp skew when a user disputes it. A skew here is the difference between two systems' timestamps for the same event once both are converted to one zone. The first reason is that a real clock drift is worth surfacing to the plant's IT. The second is that overriding the measurement to match the user's assertion "throws away the only signal there is."